Deleting a user group has a consequence for Claude Code managed settings when the group has a settings profile assigned to it: the profile stops applying through that group. The Claude Compliance API activity feed records this outcome under the type `org_claude_code_managed_settings_assignment_deactivated`. The following request lists these events:

```
GET /v1/compliance/activities?activity_types[]=org_claude_code_managed_settings_assignment_deactivated
```